**Letting Claude look things up on the internet**

A user may ask about something recent, such as the latest quantum computing developments, or about a specialized subject. Claude can go to the internet for such answers through a capability it already includes, called the web search tool. Before a developer uses it through the Claude API, their organization has to switch it on. The place to do that is the capabilities page of the settings console, https://platform.claude.com/settings/capabilities, where the setting is for the Web Search tool.